**Denials that persist across Windows sandbox sessions**

Once a path inside a retained writable directory has been denied for reading or writing, the denial stays: subsequent sessions may add more, yet none of them takes one away. Programs in the sandbox also have no way to alter the permissions on files they create in that directory. Both behaviours belong to Anthropic Sandbox Runtime (srt) on Windows (alpha), which keeps the write grant on an `allowWrite` root between sessions and keeps the `denyRead` / `denyWrite` entries beneath that kept root with it.